**Q: Before I turn on strict tool use across our Claude API integration, where won't it work?**

Strict tool use is the `strict` property on a tool definition, and it makes the tool names and inputs that Claude produces follow your definitions. Four tools don't support it: `mcp_toolset` (the MCP connector), `computer_toolset_20260801`, `browser_toolset_20260801` and the wait tool (`wait_20261101`). The two toolsets reject `strict: true` with an `invalid_request_error`, and the wait tool returns a 400 error.

One combination is also ruled out. A user-defined tool with `strict: true` can't list a code execution caller such as `"code_execution_20260120"` in `allowed_callers`, so audit any custom tool that sandbox code calls before your rollout. All other tools accept `strict`.